**Q: When is beginning with the small model the right call, and what do I gain from it?**

Starting on Claude Haiku 5.5, known as the efficiency-first approach, is best in four situations:

- You are in initial prototyping and development.
- Your application has tight latency requirements.
- Your implementation is cost-sensitive.
- Your tasks are high-volume and straightforward.

The gains are quick iteration and lower development costs. You may also never need to move on, because this approach is often sufficient for many common applications. An autocomplete feature that must respond immediately is a case of tight latency, for example. Build it on Haiku 5.5, test it thoroughly, and upgrade only if your evaluation exposes a specific capability gap.